**Claude Security plugin and public repositories**

The Claude Security plugin for Claude Code can review pull requests in GitHub Actions, a capability that Anthropic announced in beta on November 24, 2026. Anthropic warns about a specific risk when the repository is public: the results of the review can disclose a live vulnerability. This warning accompanies the instruction to use pull request review only where everyone who can push is trusted.